The server certificate of a Claude Platform MCP tunnel (research preview) deployed with Docker Compose is yours to maintain. As the operator, you monitor its expiry and renew it before that date arrives. The proxy config refers to it as `/data/tls.crt`. In the manual flow, which skips programmatic access, the signing command issues it with `-days 90`.